A freelance app builder in Lisbon could not travel to Japan for Anthropic's developer gathering. He now wonders whether he missed it entirely or can still watch some of what happened.

He can watch recordings. Code w/ Claude 2026 Tokyo was recorded, and the material is available to replay. Three kinds of content are named: keynotes, demos, and conversations with the teams behind Claude. The offer appears on claude.com, on the page for Karan Sampath's workshop "Tool, skill, or subagent? Decomposing an agent that outgrew its prompt", in these words: "Keynotes, demos, and conversations with the teams behind Claude. Recorded at Code w/ Claude 2026 Tokyo and ready to replay."